# Troubleshooting messages after upgrading to the Claude Go SDK v2

These entries apply to the Go SDK v2, which sends API version `2026-10-21` and turns `MessageParam` and `BetaMessageParam` into unions with the fields `OfUser`, `OfAssistant`, and `OfSystem`.

**Role constants are undefined.** `MessageParamRole`, `BetaMessageParamRole`, and their constants were removed. Branch on the populated field, as in `if message.OfUser != nil { blocks = message.OfUser.Content }`. For a string, call `message.GetRole()`; it returns a pointer, and that pointer is `nil` when no field is set.

**`ClearAt` or `OutputConfig` is missing from `BetaMessageParam`.** Both fields moved to `BetaSystemMessageParam`. The type formerly called `BetaMessageParamClearAt`, and its constants, now have names beginning with `BetaSystemMessageParamClearAt`.

**`NewBetaSystemMessage` won't take your text block.** It expects blocks of type `BetaSystemMessageParamContentUnion`, the element type of `BetaSystemMessageParam.Content`, which covers `text`, `tool_addition`, and `tool_removal` blocks. Rewrite the argument:

```go
// v1
anthropic.NewBetaTextBlock("Be brief.")

// v2
anthropic.BetaSystemMessageParamContentUnion{OfText: &anthropic.BetaTextBlockParam{Text: "Be brief."}}
```

Outside beta, `SystemMessageParam.Content` is a `[]TextBlockParam`.

**An original message changed after you edited a copy.** Copying a `MessageParam` copies a pointer to the same underlying message. Setting `duplicate.OfUser.Content` is visible through both values, unlike `duplicate.Content` in v1, which affected the copy alone. Allocate a new role struct when you need independent messages.

**`mcp.ToMessage` returns an error that v1 never did.** For any role besides `user` or `assistant`, the function returns an `*mcp.UnsupportedValueError`. The v1 function copied whatever role it received into the message, so callers may need a new branch for that error.